# How to write global instructions for Claude Cowork

Global instructions are a standing brief for Claude Cowork. You write the brief once in Settings, and Claude refers to it in every session, which includes each chat and each scheduled task (a recurring run that you have set up).

## Enter the brief

1. Open **Settings** in Claude.
2. Search for **instructions**.
3. Select **Instructions for Claude**. If the results also list a separate field called **Global instructions**, use that field for Cowork tasks.
4. Write your brief and save it.

## Cover three subjects

- **You:** who you are and what you do.
- **Your vocabulary:** the shorthand and acronyms you rely on, so that Claude doesn't need to ask what "the QBR deck" is.
- **Your output preferences:** format, length, tone and the like.

This template is a workable first draft:

> I'm a [role] at [company], working on [main 1–2 streams of work]. Here are some common [acronyms/shorthand] you need to know. Most of my deliverables are [docs, decks, briefs, models — whatever]. I want updates and briefs concise — lead with the recommendation, keep background to one paragraph. I like to review the .md previews before creating the final document file.

## Add to it as you work

A few sentences are enough on the first day, and the brief can stay incomplete for now. As you use Cowork more, watch for corrections that you give again and again. Remarks such as "share the bottom line up front in your responses" or "don't use Oxford commas" are candidates for the global instructions.